**Typo in the branch name, yet no exception**

*I passed `ref="relase"` by mistake and my try/except never fired. Bug?*

That is the intended behavior. On the Claude Enterprise Plugins API's `validate_repository` endpoint, a well-formed `ref` naming a branch the repository lacks still succeeds. The report has `valid: false`, and `manifest_error` says the branch was not found. Check the report in your Python code:

```python
import anthropic

client = anthropic.Anthropic()
report = client.organization.plugin_marketplaces.validate_repository(
    repository_url="https://github.com/example-org/claude-plugins",
    ref="relase",
)
print(report.valid)
```

A malformed `ref` is what produces a `400`: one that is empty, longer than 255 characters, contains `..`, or has any character besides ASCII letters, digits, `.`, `_`, `-`, `+`, and `/`.